**VS Code chat panel: plan mode on resume in Claude Code**

The chat panel of the Claude Code VS Code extension resumes a conversation in plan mode when that conversation ended in plan mode, apart from some exceptions specific to VS Code. This behavior requires Claude Code v2.1.246 or later. The same minimum version applies to restoring plan mode non-interactively with `claude -p --resume` or `claude -p --continue`, a path that has further conditions of its own.